# Four wrong assumptions about async tools errors in Claude Managed Agents

Claude Managed Agents (beta, header `managed-agents-2026-04-01`) controls async tools for a session through the `async_tools` field of the creation request. Four assumptions about the related errors sound reasonable and are false.

**"A JSON `null` means off."** The API answers `"async_tools": null` with a 400. A session without async tools comes from leaving the field out or from sending this value:

```json
{"async_tools": {"type": "disabled"}}
```

The response then has `{"type": "disabled"}`.

**"An agent that never runs can't break anything."** An agent can list predefined agents, and at session creation the API checks the model of each one for async tool support. One listed agent on an unsupported model is enough to produce `does not support async tools`, even when the session would never start that agent.

**"`model_request_failed_error` means that async tools broke."** This error type on the session's stream also covers other failed model requests. Async tools add two causes to check. In the first, the Messages API refuses async tools for the thread's model or for the organization. In the second, the workspace doesn't allow the session's inference geography.

**"Every error result on a call came from my code."** The server gives a call an error result when it closes the call, for example at an interrupt. A denied call gets an error result as well, and so does a built-in or MCP call that fails. When a closed call's work must not continue, the developer stops that work in their own code.